**Access tokens and refresh tokens in Linked billing**

An access token in Linked billing, a Claude Platform beta feature, comes with each connection between your OAuth app and a customer's Claude organization. It can bill only that connection's customer, and it expires within 1 hour. A refresh token is the credential that gets new access tokens without asking the customer again.